A gym chain's back office checks hundreds of equipment warranties to see which have lapsed. The work is split among many agents, and none of them was told what day it is. The developer assumes he must add a shell tool just so that they can look it up.

He doesn't need to. The agents in a Claude Managed Agents (beta) workflow run, a job that the session's agent plans and distributes, don't know the date and time. The workflow itself can supply them when the system prompt asks:

```text
Take the current time inside the workflow and give the date and time to every agent.
```

Today the workflow can read the clock, so this works even for an agent that has no `bash`. Two cautions apply: the clock is in UTC, and the API doesn't promise this ability.